**Rules for the MCP tunnel's `HTTPS_PROXY` value**

`HTTPS_PROXY`, which points the setup component and tunnel client of a Claude Enterprise MCP tunnel at a forward proxy, takes an address beginning with `http://`, as in `http://proxy.example.corp:3128`. Don't set `HTTP_PROXY`. `NO_PROXY` isn't needed, because only connections to Anthropic use the forward proxy. If the forward proxy requires credentials, prefer a rule that lets the stack through without them.